In a tutoring app, the left pane shows the tutor's explanation and the right pane should show a worksheet filling in as Claude Opus 5.6 composes it through a tool call. The developer, working in Python, needs to tell the two kinds of output apart.

A `client.messages.stream(...)` stream in the Claude API's Python SDK labels them. An event whose `type` is `"text"` holds its text in `event.text`. An event whose `type` is `"input_json"` holds a fragment of the tool's input in `event.partial_json`:

```python
with client.messages.stream(
    model="claude-opus-5-6", max_tokens=64000, tools=tools, messages=messages
) as stream:
    for event in stream:
        if event.type == "text":
            left_pane(event.text)
        elif event.type == "input_json":
            right_pane(event.partial_json)
    response = stream.get_final_message()
```

The fragments arrive immediately when the tool definition sets `"eager_input_streaming": True`. That setting turns off server validation of the input, so the completed arguments need checking before the tool runs.